**Get Queue Statistics on Claude Platform on AWS**

On Claude Platform on AWS, the beta Get Queue Statistics endpoint returns an environment's work queue statistics from a regional `aws-external-anthropic` host. The request is signed with SigV4 through curl's `--aws-sigv4` option, using the AWS access key ID and secret access key. A session token and a workspace ID go in headers.

```bash
curl https://aws-external-anthropic.$AWS_REGION.api.aws/v1/environments/$ENVIRONMENT_ID/work/stats \
    -H 'anthropic-version: 2026-10-21' \
    -H 'anthropic-beta: managed-agents-2026-04-01' \
    --aws-sigv4 "aws:amz:$AWS_REGION:aws-external-anthropic" \
    --user "$AWS_ACCESS_KEY_ID:$AWS_SECRET_ACCESS_KEY" \
    -H "x-amz-security-token: $AWS_SESSION_TOKEN" \
    -H "anthropic-workspace-id: $ANTHROPIC_AWS_WORKSPACE_ID"
```